An aquarium's developer wants to prove that Claude can reach the internal water-quality service, and his plan is to have a keeper click the sign-in button and call it done.

The test needs one more step. For an MCP tunnel in Claude Enterprise deployed with Docker Compose, the test request comes from a member who has signed in with **Connect** and then asks Claude to use one of the tools of the connector, the claude.ai entry that points to the MCP server. The keeper might write, "Use the water-quality connector to get today's temperature for the reef tank."

That tool call is what the developer looks for. Within 2 minutes, he searches the log of `mcp-proxy`, the tunnel stack's proxy, for `request completed`, and checks that the connector's line shows status `200` or `202`.